A browser may refuse to play audio automatically, and a web application that joins Zoom sessions has to be ready for that case. For this reason the event-handling guide in the partner-built Zoom plugin tells developers using the Zoom Video SDK for Web to register a handler for `auto-play-audio-failed`. In the guide's `ZoomEventHandler` class, a helper that tracks listeners for later cleanup, the registration sits in `setupAudioEvents()`:

```javascript
this.on('auto-play-audio-failed', this.handleAutoPlayFailed.bind(this));
```